**Mapping Bundle access onto Slack channels**

To build a map of which Slack channels receive which Claude Tag Bundles (named sets of access such as connectors and repositories), join attachment records to your channel and workspace lists. A record with an `slch_` ID points to one channel, while one with an `slws_` ID points to a workspace and counts for its channels too. These records are targets, fetched per Bundle, and the Bundles themselves come from List Bundles in the beta Claude Tag API for Claude Enterprise organizations.